A tooling developer at a game studio is wiring admin decisions about flagged plugins into the team's internal catalog. His first attempt matched on the plugin alone, so an exception granted for one release appeared to cover every release.

The `claude_plugin_security_scan_override_updated` activity in the Claude Compliance API (`GET /v1/compliance/activities`) records an administrator allowing a plugin version despite its security scan's verdict, or that allowance being revoked, and it pins the decision down more finely. `marketplace_id` and `plugin_id` identify the plugin. `plugin_version` is the version the decision applies to, as the security scan reported it, and `plugin_version_id` is the identifier of that version. `scan_id` identifies the security scan whose verdict the decision applies to. All five are required strings. He keys his catalog on `plugin_version_id` and stores `scan_id` beside it, so each exception stays tied to one version and one scan.